A travel booking service written in Rust already traces its database queries and partner calls with OpenTelemetry. The calls to Claude that write itinerary summaries show up as unexplained gaps, and an engineer is about to wrap each one in hand-made timing code.

The Anthropic Rust SDK (beta) can report these calls itself. When the `opentelemetry-0_33` Cargo feature is on, the SDK emits a span, which is one recorded operation in a trace, for each request. Cargo features are optional parts of a crate, and this one is enabled like so:

```bash
cargo add anthropic --features opentelemetry-0_33
```

The spans go to the OpenTelemetry tracer provider that the application registers, so the booking service needs to register one. The setup is shown under `telemetry` in the crate's docs.rs reference at https://docs.rs/anthropic.